**Filling a local store with MCP server metadata**

No guarantee of uptime or data durability comes with the MCP Registry, which is in preview. A downstream service that builds on it, known as an aggregator, should therefore keep the data in a store of its own and refresh it regularly but not often; once per hour is an example of a suitable interval. Fetching needs no authentication and allows only reads. The interface for this job is the MCP Registry REST API, located at `https://registry.modelcontextprotocol.io`.